**How do I let people log in to Claude Desktop from either of our two organizations and nothing else?**

*I thought the login restriction only took one org ID.*

It takes several. Administrators on Team or Enterprise plans restrict Claude Desktop logins with the `forceLoginOrgUUID` policy key. To accept more than one organization, write a JSON array of organization UUIDs and save the whole array as a single string value:

```
["<uuid-1>","<uuid-2>"]
```

Any listed organization is accepted, and login fails for an account that belongs to none of them. A single UUID string pre-selects its organization during login, whereas an array pre-selects nothing. Claude Desktop reads the key at launch, so quit and reopen the app after changing it.